**Q: When the legal-builder-hub cold-start interview finishes, does Claude write up a long document about my practice?**

No. The cold-start-interview skill of the legal-builder-hub plugin, in Anthropic's GitHub repository anthropics/claude-for-legal, tells Claude to keep the written practice profile short. The practice profile is the configuration file that records what you said in the interview. For this writing step the skill names three things to include: the profile itself, the list of skills that were installed, and your registry preferences. A registry here is a collection of community skills that the plugin browses. Claude is told to follow the template at `${CLAUDE_PLUGIN_ROOT}/CLAUDE.md` for the structure, and the finished file is written to `~/.claude/plugins/config/claude-for-legal/legal-builder-hub/CLAUDE.md`.